# One gateway setup, translated into C#, Go and Java

Suppose a company gateway sits between your services and the Claude API. The gateway admits callers by an authentication token, and the Claude API behind it needs an API key. The Anthropic C# v12, Go v1 and Java v2 SDKs made this easy: a client given both values sent both, each in its own header. That code must change for API version `2026-10-21`, since a C# v13, Go v2 or Java v3 client holds a single credential. The key now travels as a header that you add yourself.

| SDK | How the token is sent | How the key is sent |
|---|---|---|
| C# v13 | `AuthToken` stays | `X-Api-Key` in `ExtraHeaders` |
| Go v2 | `option.WithAuthToken` stays | `X-Api-Key` through `option.WithHeader` |
| Java v3 | `putHeader` for `Authorization` | `putHeader` for `X-Api-Key` |

In Go, the token remains the client's credential:

```go
client := anthropic.NewClient(
	option.WithAuthToken(gatewayToken),
	option.WithHeader("X-Api-Key", apiKey),
)
```

Java differs. Both headers are written by hand, in place of the paired `.apiKey()` and `.authToken()` calls:

```java
AnthropicClient client = AnthropicOkHttpClient.builder()
    .putHeader("Authorization", "Bearer " + gatewayToken)
    .putHeader("X-Api-Key", apiKey)
    .build();
```

Whichever language the caller uses, the gateway has one duty of its own. It receives two headers, but the Claude API expects one credential for each request, so the gateway removes its `Authorization` header before forwarding.